**Briefing: the Shippo plugin in the Claude marketplace**

**What it is.** Shippo is a plugin for shipping packages, listed in the Claude marketplace at claude.com/marketplace/plugins/shippo.

**What it offers.** The Shippo listing names six capabilities:

1. Multi-carrier rate shopping, meaning a comparison of shipping prices from several carriers
2. Label generation
3. Package tracking
4. Address validation
5. Customs declarations
6. Batch processing from CSV files

**Which carriers it reaches.** A carrier is the service that transports the package. According to the listing, Shippo connects the user to "USPS, UPS, FedEx, DHL, and 40+ carriers." The stated purpose of these connections is to let a person handle a shipment end to end inside Claude.

**How it is operated.** Users ask for what they want in plain language. The listing gives four kinds of request as examples: rate-shopping a parcel, buying the right label, checking a delivery status, and confirming an address before shipping.

**Who it is meant for.** Two audiences are named in the listing. One is people who run a store, and the other is people who just need to send a package. For both groups, the listing's claim is the same: Shippo "turns a pile of carrier accounts into one simple conversation."